**Troubleshooting a custom manifest deployment of Claude for Microsoft 365**

Most problems with the Claude for Microsoft 365 add-in turn up around custom manifest deployment. Typical symptoms are a missing add-in, configuration that stays old after an update, and failed sign-in. An admin may also want to check a manifest ahead of uploading it for the whole tenant, by sideloading and validating it locally. One command handles both the diagnosis and the local check:

```text
/claude-for-msft-365-install:debug
```